**Q: I assumed I'd need to script exactly when Claude hands work off to helper agents. Is that required?**

It isn't with Claude's latest models. They handle subagent orchestration natively, a subagent being a specialized helper to which Claude delegates work. These models notice when a task would gain from delegation and hand it off on their own initiative, with no explicit instruction from you. Your part is the tooling: make well-defined subagent tools available and describe them in your tool definitions. After that, let Claude decide when to delegate. Watch for overuse, though, since Claude Opus 4.6 in particular leans strongly toward spawning subagents.